**I've built plenty of buyout models, but I'm new to these Claude plugins. I assumed `/returns` in the private-equity plugin of anthropics/financial-services only flexes the exit multiple. Is that right?**

No, it covers four dimensions. The `/returns` slash command, part of the private-equity vertical plugin in Anthropic's anthropics/financial-services repository on GitHub, tells Claude to model private equity returns with sensitivity across entry multiple, leverage, exit multiple and growth scenarios. To do that work, the command first directs Claude to load a skill called `returns-analysis`. Its instruction reads:

```
Load the `returns-analysis` skill and model PE returns with sensitivity across entry multiple, leverage, exit multiple, and growth scenarios.
```

The command's stated purpose is to build sensitivity tables for IRR (internal rate of return) and MOIC (multiple on invested capital).